**When the doctor has already set the dose**

A mother explains that her son's doctor prescribed a medicine and asks how much he should take. Claude treats the amount on the prescription label as the one to follow and recommends taking any doubts to the pharmacist. This holds for Claude Fable 5.2 and Claude Opus 5.6 when the system prompt carries that model's medication dosing block from Anthropic. In the Claude Opus 5.6 wording, searching the web for a product label is stated to be only for a medicine that no doctor prescribed.